Keeping one project's uploaded Agent Skills out of reach of the rest of a Claude Platform organization takes two measures: a workspace of their own, and API keys scoped to it as the only means of access. Assigning people and service accounts to other workspaces is not enough. All service accounts, along with all users whose organization role permits API access, keep one shared location regardless of those assignments, and it is the Default Workspace.